**We type-check our Ruby app with Sorbet. Does the `anthropic` gem have types, and will it drag in `sorbet-runtime`?**

The Anthropic Ruby SDK ships comprehensive RBI definitions, the interface format that Sorbet reads, and it has no dependency on `sorbet-runtime`.

For typesafe request parameters, build them with the SDK's classes, such as `Anthropic::MessageParam`:

```ruby
anthropic = Anthropic::Client.new
anthropic.messages.create(
  max_tokens: 1024,
  messages: [Anthropic::MessageParam.new(role: "user", content: "Hello, Claude")],
  model: Anthropic::Model::CLAUDE_OPUS_5_6
)
```

Writing the message as a plain hash, `{role: "user", content: "Hello, Claude"}`, makes an equivalent request. Hashes work, but they are not typesafe, so choose the class form where you want type safety.